The launch-watcher agent, which scans launch-tracker tickets for the Product Counsel Plugin in Anthropic's claude-for-legal repository, carries a list of privacy trigger keywords that flag a ticket beyond the risk calibration patterns. The list includes "new data", "collect" and "tracking"; "health", "medical" and "HIPAA"; and "personal data", "PII" and "user data". Tickets that mention changes to "terms", "policy" or "agreement" are flagged under the same privacy heading.